An IAM role on the runner is how CI and automation jobs authenticate Claude Code to Claude Platform on AWS with SigV4 request signing. The role must have permission to invoke the Anthropic service, and `AWS_REGION` must be set:

```bash
export AWS_REGION=us-east-1
```

The standard AWS credential chain, which Claude Code uses to find credentials for signing, picks up the role automatically. The value `us-east-1` is an example region.